# Worked Example: Reading a Colleague's Role and Join Date in Terraform

An engineer who works in a Console organization knows a colleague's email address and wants that person's role and join date. The `anthropic_organization_user` data source in the Anthropic Terraform provider, which is in public beta, supplies both.

```hcl
data "anthropic_organization_user" "colleague" {
  find_one_by = {
    email = "colleague@example.com"
  }
}

output "role" {
  value = data.anthropic_organization_user.colleague.role
}

output "joined" {
  value = data.anthropic_organization_user.colleague.added_at
}
```

The lookup uses `email`, a String filter on user email. It is one of two optional filters within `find_one_by`. The other is `roles`, a List of String that filters by role.

Both outputs draw on read-only String attributes. There are five of these in total, and the example leaves `email`, `id` and `name` unused. The `joined` output carries `added_at`, an RFC 3339 datetime string that indicates when the User joined the Organization. The `role` output carries the User's organization role, whose available values are "admin", "billing", "claude_code_user", "developer", "managed", "membership_admin", "owner", "primary_owner" and "user".

Had the engineer filtered by `roles` instead, the organization type would have determined the valid choices. Console and API organizations accept `user`, `developer`, `billing`, `admin` and `claude_code_user`, so the engineer would choose from those five. A Claude Enterprise organization accepts a different set: `user`, `owner`, `primary_owner`, `membership_admin` and `managed`.